**I store activity IDs from the Claude Activity Feed. I assumed I could pass one to the transparency log to get its inclusion proof, but I can't find the parameter.**

That parameter doesn't exist, because the endpoint offers no lookup by activity ID. `GET /v1/compliance/transparency_log/inclusion`, part of the beta Access Transparency log on the Compliance API, takes `leaf_index`, the event's position in the log. The value arrives on the event itself: the Activity Feed serves it as `transparency_log_leaf_index`. Read that field and pass it as `leaf_index`. Then check the returned proof, which shows that the event is in the log, against the event bytes you fetched from the feed.